An associate defending a client accused of infringement needs to show that the patent's claims were not new. He expects to spend days hunting through old references before he can advise anyone.

That task is invalidity work, and Anthropic's case study describes how Claude handles it inside Solve Intelligence. Claude interprets the claims, generates search strategies, reviews candidate references, traces citation networks, and tests each document against individual claim limitations. Teams schedule the run off-hours or overnight, which Angel Wang, Solve Intelligence's Partnerships Lead, described as compressing it "into hours when you don't even need to be awake." The associate would come back to cited analysis and spend the day deciding what holds up and what to tell the client.